Hannah, a university student, does most of her reading in OpenDyslexic and has set it up in her other study tools. She wondered whether Claude could display that typeface too, and what else was available if she wanted to compare.

The Claude app includes it among the choices for Interface font, the setting that controls the font of the app's interface. There are five options:

- Default
- Anthropic Sans
- System
- OpenDyslexic
- Atkinson Hyperlegible Next

To pick one, Hannah opens Settings > Appearance (Settings > General in the older Settings layout), finds Interface font, and selects OpenDyslexic. She can try Atkinson Hyperlegible Next from the same list. If she wants Claude's answers to appear in her chosen font as well, she sets Response font to Match interface.